Noor's vulnerability scan has finished, and she needs two things from it: something her team can read on Monday, and something her script can parse to open tickets. She was ready to copy text out of the terminal by hand.

The Claude Security plugin already writes both. After a scan in a Claude Code session, the results sit in a timestamped `CLAUDE-SECURITY-<timestamp>/` directory, located in the folder where she started Claude Code.

* `CLAUDE-SECURITY-RESULTS.md` is the report. For each finding it gives an ID, such as `F1`, along with the impact, exploit scenario, severity, confidence, and recommendation.
* `CLAUDE-SECURITY-RESULTS.jsonl` holds the same findings in machine-readable form, with one JSON object per line.

Noor shares the Markdown file with the team and points her script at the JSONL file.